A trivia-night company has Claude Fable 5.1 write questions and generate picture-round images by running code. A developer has opened a ticket to build a step that records where each piece came from, and asks whether the platform marks any of it already.

The September 1, 2026 release notes described two kinds of content marking. Text generated by Claude Fable 5.1 and Claude Mythos 5.1 carries Anthropic's text watermark, which covers the questions. Supported image, video, and audio files that Claude produces through the code execution tool carry C2PA Content Credentials when they are retrieved through the Files API on the Claude API, which covers supported picture-round images fetched that way.

Neither kind of marking requires changes to requests or to response handling, so the existing integration stays as written.